Before approving a project, an engineering manager named Olu asks what an automatic check-and-fix cycle looks like in practice and how long one has taken.

Outcomes in Claude Managed Agents (beta) has a worked case. In this feature a writer agent drafts an artifact, a grader agent checks it against a rubric, and the writer revises on the feedback. In the Claude Cookbook example published May 3, 2026, the artifact was a cited research brief on EV fast-charging economics. The first pass met 5 of 7 coverage items, the second met 6 of 7, and the third met 7 of 7 with 6 of 6 citations verified. The loop reached `satisfied` after three grading passes in 12m 56s, under a `max_iterations` of 5.

Olu should read these figures as one run and not a benchmark, since results will likely differ on another run.